**One getting-started guide per Google Cloud offering**

Both Claude Models on Google Cloud (Anthropic managed) and Claude Models on Google Cloud (Google managed) come with a getting-started guide of their own. In the first offering Anthropic operates the Claude API, and in the second Google operates Claude models within Agent Platform. The guides open differently, with account setup for the Anthropic managed offering and an SDK install for the Google managed one. Each guide then walks through making a first request.